**Localizing an agent's search results**

When an agent's searches should be localized, Claude Managed Agents (beta header `managed-agents-2026-04-01`) takes a location object on the agent toolset's `web_search` entry. It has no role on `web_fetch`. Developers who have localized search through the Messages API can reuse the same fields, and the name carries over too: `user_location`. The Python toolset below sets a country and a time zone:

```python
{
    "type": "agent_toolset_20260401",
    "configs": [
        {
            "name": "web_search",
            "user_location": {
                "type": "approximate",
                "country": "US",
                "timezone": "America/Los_Angeles",
            },
        }
    ],
}
```